An office administrator at a small architecture studio keeps a shared page of reference links for each tool the staff use. Under Claude, the entry on personal data is a patchwork of forum comments and a coworker's half-remembered summary. He wants to replace it with what Anthropic itself has written.

Anthropic explains how it handles personal data in three places:

- its Privacy Policy
- its Data Processing Addendum
- its Help Center articles

These fit his purpose because they are the materials Anthropic names when it describes its approach to GDPR, the European data protection law, and related issues. They address personal data that comes directly from consumers as well as cases where Anthropic acts as a processor, meaning it handles the data for its customers. He can delete the secondhand notes and list these three in their place.